Rosa owns a small bakery and uses Claude for much of her office work. When a regular customer asks about a payment from last week, she wishes she could look it up from Claude instead of switching to another screen. Her shop takes its payments through Square.

Square is listed as a plugin in the Claude marketplace, at claude.com/marketplace/plugins/square. The listing sums up its purpose in one line: "Search and manage transaction, merchant, and payment data". A customer's past payment is the kind of record that this line names, which makes the plugin a match for Rosa's question.

To add it, she goes to the Square page in the Claude marketplace and selects "Add to Claude", a link that opens in a new tab.